`betas` is an optional List of String argument of `anthropic_beta_environments`, a data source in the Anthropic Terraform provider. Its values are sent in the `anthropic-beta` header. They are additive: the data source always sends `managed-agents-2026-04-01` in that header, the provider's own `betas` are sent too, and the data source's `betas` go on top of both.